**Get Work Item: error codes**

Get Work Item, the beta Claude API endpoint `GET /v1/environments/{environment_id}/work/{work_id}`, lists two error codes. Each one appears as the value of `error.details.error_code` in the response body:

- `claude_code_key_creator_not_member`, HTTP status 400
- `organization_on_hold`, HTTP status 400

The general HTTP errors, which any method can return, are possible as well.